**Where to keep context that Claude needs only sometimes**

A scientist might have notes on methods that matter for some questions and not for others. Context like this calls for selective access, and the way to provide it is to store it in files that Claude can reference. Those files may live on the user's own computer, in a third-party cloud drive that has been connected, or in a Claude project, where Claude can read them all in each chat. Any of these locations serves as the folder with files, one of the ways to give Claude standing instructions.